Interface evaluations are the category of commerce-agent test that Anthropic's "A guide to the anatomy of effective commerce agents" (September 2, 2026) devotes to what the user sees. They ensure that the right component is rendered, that item caps are respected, and that no internal identifiers appear in user-facing text. The authors, Ali Shazal and Matthew Koen, add that timeouts and empty results should be tested as well.